**BioProject PRJNA432544 and its GEO SuperSeries**

To illustrate how a GEO SuperSeries (a series holding several SubSeries) maps to a BioProject, the bio-research plugin's nextflow-development skill uses BioProject PRJNA432544. That link matters because the skill's `sra_geo_fetch.py` script retrieves a SuperSeries' SRA runs from the associated BioProject. The SuperSeries tied to PRJNA432544 in the skill's GEO/SRA data acquisition reference is GSE110004.